**Is there any chance the Claude Sonnet 5.5 results from Anthropic's late-September cost runs were partly another model's work? And was that the released model?**

No other model contributed answers: in the September 24, 2026, benchmark runs of Claude Sonnet 5.5, no attempt was answered by a fallback model, meaning a substitute that responds in place of the requested one. The model under test, however, was a pre-release build of Claude Sonnet 5.5. Keep that caveat attached when you cite the scores or costs from that date. As with the other comparisons in Anthropic's cost-optimization measurements, the numbers work as a guide, and you should confirm them by running Claude Sonnet 5.5 on your own tasks.